An investment associate receives agent-written briefs with long lists of links. Nothing shows which sentence on each page backs the claim, so neither he nor an automated checker has much to test.

The fix is to shape the writer's output for Outcomes, the Claude Managed Agents (beta) feature in which a grader agent checks work against a rubric. In the Claude Cookbook Outcomes guide (May 3, 2026), the writer agent's system prompt limited it to six sources, each with a short verbatim quote. The prompt included these lines:

```text
[n] "verbatim quote from the page, 25 words or fewer" - Title - URL
Only cite pages you actually fetched and read. The quote must be copied character-for-character from the page. Cite no more than 6 sources total.
```

With that format, the grader can fetch every cited URL, search the page for the quoted string, and check that the quote supports the claim.